**Q: Our homegrown HTTP wrapper adds `x-api-key` and `anthropic-workspace-id` to every Claude call. Can we reuse it unchanged for Claude Models on Google Cloud (Anthropic managed)?**

No, both of those headers have to go. Raw requests to this platform authenticate with a Google access token sent as a bearer token:

```
Authorization: Bearer <Google access token>
```

Leave out `x-api-key`, since the platform has no API keys. Leave out `anthropic-workspace-id` too, because the URL already carries the workspace ID. That URL differs from the Claude API's, so copy it from Anthropic's documentation page for the platform.

Much of your wrapper survives. Request bodies, streaming, responses and the `anthropic-version` and `anthropic-beta` headers match the Claude API's.